Every time Claude Code wants to run the test suite or open a file, Noor has to approve it, and during a test-fixing session the prompts pile up.

The `--allowedTools` flag (also spelled `--allowed-tools`) lists tools that execute without prompting for permission. Entries use permission rule syntax, which supports pattern matching:

```bash
claude --allowedTools "Bash(npm test)" "Read"
```

Now `npm test` and file reads go through without asking, with some exceptions, such as reads from network paths. If Noor names one of the task-tracking tools in the list, Claude Code also opts the session in to them.

This flag controls prompting, not availability. If her goal were to limit which tools Claude can use at all, the right flag would be `--tools`.